A property-management startup has built a tenant assistant with Managed Agents on Claude Platform. The product lead now asks for a "show me where the lease says that" link beneath each answer, and a developer searches for an agent setting that would attach supporting passages to replies.

The feature that matches the request is citations, which returns the exact document text behind each of Claude's claims. Citations are not available in Managed Agents, so there is nothing to enable there. The feature is offered through the Messages API, for all models.

For lease questions, the developer therefore sends a Messages API request with the lease as a `document` content block carrying `"citations": {"enabled": True}` (Python syntax). Text blocks in the response can then include a `citations` list, where each entry gives `cited_text` and `document_index` for building the link.